Bedtime stories in a children's reading app come from Claude Sonnet 5.6 as JSON with a `title` and a long `story` string. On the Claude API the story appears with a typing effect. After a test deployment on Amazon Bedrock, the whole text sometimes lands in one lump.

Both behaviors are expected when streaming JSON outputs, the structured outputs feature set through `output_config.format`. A long string value usually arrives word by word, starting after its first 200 bytes. On Amazon Bedrock and on Claude Models on Google Cloud (Google managed), any long string can be delivered all at once.

To look the same everywhere, the app can buffer what it receives and pace the animation itself. Keeping `story` free of `enum`, `const`, `format` and `pattern` also matters, because a string with one of those keywords can arrive whole regardless of platform.